**Q:** Building an assistant in Go that can send mail, but only to addresses I approve. What does that tool look like with the tool runner?

**A:** In the Go SDK's beta tool runner for the Claude API (`toolrunner` package), create the tool with `toolrunner.NewBetaToolFromJSONSchema` and put the approval check first in the handler:

```go
type SendEmailInput struct {
    To string `json:"to" jsonschema:"required"`
}

sendEmailTool, err := toolrunner.NewBetaToolFromJSONSchema("send_email", "Send an email",
    func(ctx context.Context, input SendEmailInput) (anthropic.BetaToolResultBlockParamContentUnion, error) {
        if !approved(input.To) {
            return anthropic.BetaToolResultBlockParamContentUnion{}, fmt.Errorf("denied by the user: %s", input.To)
        }
        if err := sendEmail(input.To); err != nil {
            return anthropic.BetaToolResultBlockParamContentUnion{}, err
        }
        return anthropic.BetaToolResultBlockParamContentUnion{
            OfText: &anthropic.BetaTextBlockParam{Text: "sent to " + input.To},
        }, nil
    },
)
```

You write `approved` and `sendEmail` yourself. A refusal and a failed send both return the empty union plus an error, while success returns a text block and `nil`. Handlers in one turn run concurrently, so `approved` must tolerate parallel calls.